**Fountain Copilot**

Fountain Copilot is the orchestration agent in Fountain's frontline workforce management platform. Users set up, operate, optimize and support their frontline operations through natural language, while Claude coordinates actions across specialized agents. Anthropic's case study on Fountain adds that Claude also powers the platform's automated candidate screening, which reviews applications, matches criteria and routes candidates based on fit.